**Q: We use customer-managed encryption keys. I expected Cowork cloud sessions to show up in our OpenTelemetry monitoring once the collector was set up properly, but nothing arrives. Is there a setting I'm missing?**

The collector setup may well be correct. With customer-managed encryption keys (CMEK), Cowork sessions that run in the cloud send no OpenTelemetry monitoring events at all. This holds separately from the usual cloud requirements, such as a publicly reachable collector, an `https://` endpoint, and port 443, so satisfying those doesn't make cloud events appear while CMEK is in use. Anthropic's page "What CMEK covers on Claude Enterprise" gives more detail.